**`"thinking": ""` is the default**

In a Claude API `thinking` block, empty `thinking` text is normal: the text is empty by default and the `signature` carries the reasoning. A serializer that skips such a block as empty is filtering thinking blocks, no differently from code that deliberately removes `thinking` or `redacted_thinking` types. A preserved thinking review, for models such as Claude Fable 5.2 and Claude Haiku 5.5, treats both as thinking-handling paths to check.